Google services connect to Claude Tag in one of two ways: with a service-account key, or by signing in with an account made for Claude. Either method gives the agent one credential with access to the data the Slack channel needs. Both follow from how Claude Tag connectors work, since a connector authenticates the agent and not a person. Adding the connector requires the **Owner** role or the **Claude Tag Admin** permission in the Claude organization.